A sports-statistics site already has a standard proxy template: it rewrites URL prefixes, buffers and caches responses, and retries failed requests on another backend. An engineer plans to reuse it for the new match-analysis agent's server.

Each of those habits conflicts with what self-hosted Claude Managed Agents requires of the TLS-terminating load balancer or ingress in front of the `cma-server` Service on Kubernetes. That layer must:

- Pass request paths and headers through unchanged, so the prefix rewrite has to go.
- Pass responses through unbuffered.
- Never cache a response.
- Never resend a `POST` that a server already accepted, which rules out any retry rule that could replay one.

The engineer should give the agent server's route its own configuration with those template features removed, and do it before clients outside the cluster connect.